A sales manager at an office furniture supplier notices that her reps spend the first part of each day deciding whom to call. A company that is hiring or has just raised money would be the obvious place to start, but nobody has time to check the whole list.

Anthropic's business development team handles this with an overnight account sweep in Claude Cowork. The sweep runs across every account and pulls warm signals, which include hiring intent and funding news. Because the checking happens overnight, business development representatives (BDRs) start the day already knowing where to focus. Anthropic shows the sweep in its on-demand webinar "Claude for Business Development Representatives", where it is the second of two workflows built live, after an inbox workflow that drafts replies automatically.